**There's a typo in the system prompt of version 1 of my agent. Is there a patch-in-place option in Claude Managed Agents so I can fix it without the number moving?**

There isn't. In Claude Managed Agents (beta), an agent is the reusable, versioned object that holds the model, system prompt and tools, and it is immutable per version. Once version 1 exists, its contents stay as they are, typo included. You correct the text by updating the agent, and an update that changes the agent creates a new version. With the Java SDK:

```java
import com.anthropic.models.beta.agents.AgentUpdateParams;

var updatedAgent = client.beta().agents().update(agent.id(), AgentUpdateParams.builder()
    .version(agent.version())
    .system("You are a helpful coding assistant.")
    .build());
System.out.println("New version: " + updatedAgent.version());
```

The corrected prompt belongs to the version reported by `updatedAgent.version()`, not to version 1.